**`refusing to start: this pod can still reach`: meaning and usual causes**

This log line comes from the `worker` container of a self-hosted Claude Managed Agents sandbox pod on Kubernetes. It appears when a startup check, a connection test against addresses that should be blocked, manages to connect. The address that the pod reached follows the text. Three causes are common:

* The network plugin isn't enforcing network policies for that address's IP version.
* A network policy or host firewall rule that you wrote opens the address.
* The address is a DNS server running on the node.